"Kept" is one of three statuses given to a change measured alone in a measured latency search on a Claude API workload, the others being "can't tell" and "dropped". It means that the change did its job on this workload. For most changes, that is a shorter wait on the chosen metric. For a limit, it means quality held, recorded along with how many tasks the limit ended and the new worst case. Any cost in quality or money is noted, and a kept change with such a cost is called a trade.